**Correct path, valid key, still Not Found**

An HTTP client that sends only an API key and a version header gets 404 Not Found from every Claude Enterprise connector endpoint, even when the URL is right. The feature behind those endpoints is in beta, so each request has to opt in. It's also withheld from any organization that has HIPAA readiness enabled. For an eligible organization, add `anthropic-beta: ce-connectors-2026-09-16` to all calls to the Admin API's Connectors API, including those for connector requests and request blocks.